**What counts as an "actor" in Claude's usage reports? Is it always a person?**

No. In the Usage and Cost Analytics API (beta), `actor` is whoever a request is attributed to. It can be a user, a service account, or a federated cloud identity, meaning an AWS or Google Cloud principal for organizations that reach Claude through their cloud platform. When none of those stands behind the request, the API key itself is the actor. Grouped rows hold an object whose `type` field tells you the kind, and usage tied to no identity shows `actor: null`. In Python:

```python
client = anthropic.Anthropic()

rows = client.beta.organization.analytics.usage.list(
    starting_at="2026-09-01T00:00:00Z",
    ending_at="2026-10-01T00:00:00Z",
    group_by=["actor"],
    order_by="requests",
    limit=25,
)

for row in rows:
    print(f"{row.group.actor}: {row.usage.requests}")
```